`POST /v1/organizations/webhooks` is the Claude API operation that creates an organization webhook endpoint, which is an HTTPS URL registered to receive event deliveries from Anthropic. Its full address is `https://api.anthropic.com/v1/organizations/webhooks`. The operation is in beta, so every request must carry this header:

```
anthropic-beta: webhooks-2026-10-07
```

Anthropic turns the feature on for each organization, and it is not available to organizations with HIPAA readiness enabled.